Windsor.ai for Social Media, a plugin in the Claude marketplace, handles responses as well as publishing. Its listing states that on Instagram it can reply to comments, hide them or delete them. On Threads it can answer replies, and for Google it can reply to reviews. These actions run from Claude through Windsor.ai.